**The division of labour in Claude Code**

Anthropic's product page for Claude Code describes a split between the person who directs the work and the tool that carries it out. The user is cast as "the architect and orchestrator," the one who sets the direction. Once the user has described what is wanted, Claude Code plans, writes code, runs tests, and opens pull requests. It can work on several tasks at once, and it can surface the decisions that the user needs to make for the work to continue.

The jobs that fit this arrangement vary in size. At the small end, Anthropic names routine work like bug fixes and testing. At the large end are refactors and new features, which it characterises as long-running and asynchronous.

This work is done through tools that a developer already uses. According to Anthropic, Claude Code connects with the command line tools behind development, in areas that include deployment, databases, monitoring, and version control. The company presents this as enhancing an existing stack rather than adding one more interface to juggle.

One customer quoted on the page, co-founder Simon Last, describes the same split from the human side: "Claude Code is moving our team up a level: we decide what needs to happen, and smooth the process so it can build and verify end-to-end." His account also reflects running work in parallel. "A big part of my job now," he said, "is to keep as many instances of Claude Code busy as possible."